`putHeader("anthropic-version", version)` adds a second value to the header when an interceptor calls it in the Claude API Java SDK release for API version `2026-10-21`. The client has already placed its default `anthropic-version` on the request by the time interceptors run, whereas in v2 the backend added it after them. An interceptor that sets its own version must call `replaceHeaders` instead.

```java
// Before
request.toBuilder()
    .putHeader("anthropic-version", version)
    .build();

// After
request.toBuilder()
    .replaceHeaders("anthropic-version", version)
    .build();
```